Anthropic's "Claude Rearview Roadmap Review: November 2026" webinar, scheduled for November 19, 2026, had an announced format with two specific elements. One launch was to get a full live demo, showing how that launch works end to end. The session was also to include 15 minutes of open Q&A, meaning time for questions and answers.